**Validate tool calls** and **Check files** are organization settings that determine whether two kinds of Inference hooks frames are sent. A frame is a request to the AI security server, the HTTPS service that gives allow or deny verdicts for a Claude Enterprise organization. Tool call frames go out only where **Validate tool calls** is on, and file frames only where **Check files** is on. Since an organization can receive some kinds and not others, the server must not count on seeing all three of prompt, tool call, and file frames.